**Q: Am I right that the time limit for Claude Code Action is now set on the job rather than on the action itself?**

You are. Claude Code Action v1.0 deprecates the v0.x `timeout_minutes` input and replaces it with GitHub Actions' own `timeout-minutes` setting. That setting is configured at the job level instead of as an input under the action's `with:` block. The spelling changes too, from an underscore to a hyphen. A workflow that had `timeout_minutes: 30` among its inputs becomes:

```yaml
jobs:
  claude-task:
    runs-on: ubuntu-latest
    timeout-minutes: 30 # Moved to job level
    steps:
      - uses: anthropics/claude-code-action@v1
        with:
          anthropic_api_key: ${{ secrets.ANTHROPIC_API_KEY }}
```